A marketing operations specialist at a travel agency set up Zoom's assistant to appear on the cruise deals page. She visits the page several times and nothing shows up.

The Zoom plugin, a partner-built Claude plugin in Anthropic's knowledge-work-plugins repository, calls this issue "Campaign Not Triggering" in the web troubleshooting guide of its virtual-agent skill. The guide gives two steps, one aimed at the setup and one at the traffic in the browser.

The first is to validate the campaign's targeting rules and page conditions. For the specialist, that means checking whether the cruise deals page actually meets the conditions she configured.

The second is to inspect network calls and config/style responses. She can do this with a developer, who loads the page, reviews the requests it makes and reads what comes back for configuration and style.